No infringement factors get analyzed until the user has answered four questions. What evidence exists, for example a packaging photo, a code excerpt, a URL, a screenshot or an ex-employee contract? Is a laches or statute of limitations clock running? Which country, circuit or court applies, with US federal assumed when none is given and possible foreign law flagged? Is the user potentially senior or potentially accused? Claude poses these as the common intake of `infringement-triage`, a skill in Anthropic's claude-for-legal ip-legal plugin.